**Prompt caching prices for Claude Sonnet 5.6**

*We resend a long prompt on many requests and want to cache it. What do writes and reads cost on Sonnet 5.6?*

Prompt caching on Claude Sonnet 5.6 (`claude-sonnet-5-6`) has three prices, each per million tokens (MTok). A 5-minute cache write costs $2.50 / MTok, and a 1-hour cache write costs $4 / MTok. A cache read costs $0.10 / MTok.

Compare these with the base input price of $2 / MTok for Claude Sonnet 5.6. Both kinds of write cost more than ordinary input, while a read is 5% of it. The read percentage differs between Claude models, so the $0.10 figure and the 5% rate here should be taken as the Claude Sonnet 5.6 price.